The Claude on-call agent described in `ONBOARD.md` of Anthropic's oncall-kit has four jobs: it watches the alert channels, posts a first-pass diagnosis when something fires, keeps the incident log and writes the Monday handoff. The guide calls it read-only, meaning that it proposes and humans act. Its behavior comes from markdown files in the repository, namely playbooks and policy, and all of them are changed by pull request.